**One flat list for resolving citations across tool calls**

Picture a Claude Messages API request in which a custom search tool ran twice, returning three `search_result` blocks the first time and two the second. The first batch occupies positions 0, 1 and 2, and the second batch takes 3 and 4. An application that wants to look up cited results should walk all messages in order, collect every `search_result` block, whether it sits in a user message or a tool result, and index that single list. The citation field holding the position in this list is `search_result_index`.